Late on a Thursday, Kwame runs an apply to register his media company's bucket with Anthropic, and it fails with a list of checks that the bucket didn't pass. He needs to know what happens when he tries again.

In the Anthropic Terraform provider (public beta), creating External Storage (`anthropic_beta_external_storage`), a bucket in the organization's own cloud account that receives inference data, also activates it. Activation is the moment when Anthropic checks the bucket. If a check fails, the apply fails and shows the failed checks, which is the output Kwame is reading. The next apply replaces the storage.

Because the bucket and Anthropic's access to it are meant to be set up before a create, Kwame reads the failed checks, corrects the bucket or the access, and then applies again, expecting a replacement.